"If a role can decrypt with our key, can it call the key directly?" The question reaches a developer of greenhouse-monitoring software from a grower that supplies its own bucket and key.

For Enterprise Frontier Safeguards (EFS) on Claude Platform, the Amazon S3 Terraform setup file restricts that route. The verify, transcripts and review roles each carry this statement:

```hcl
{
  Sid       = "EncryptAndDecryptThroughS3"
  Effect    = "Allow"
  Action    = ["kms:GenerateDataKey", "kms:Decrypt"]
  Resource  = aws_kms_key.retention.arn
  Condition = { StringEquals = { "kms:ViaService" = local.s3_via_service } }
},
```

Because of the `kms:ViaService` condition, these three roles can generate data keys and decrypt with the bucket's KMS key only when the call passes through S3. The developer can show the grower this excerpt from the review-only copy, while noting that the grower runs only the file from the **Connect storage** dialog box.